When should monitoring of the beta Access Transparency transparency log escalate? A brief `404` on an inclusion proof for a freshly served event is transient, since a signed checkpoint covering that position is published shortly. The case to escalate is a proof that remains unavailable long after such a checkpoint was due. Until inclusion is verified, do not count the event as committed, because the number the Compliance API Activity Feed put on it, `transparency_log_leaf_index`, is a pointer and not a proof.